**Ran `/reload-plugins` in Claude Code after a hook failed on a missing plugin directory. How do I read the output?**

There are three outcomes to tell apart:

- **`Reloaded:` with no errors line.** The plugin's hooks no longer point at the missing directory.
- **`N errors during load. Run /plugin for details.`** Open the **Errors** tab in `/plugin` and fix the problem named in the message there.
- **A line ending `Run /reload-plugins --force to apply.`** Nothing reloaded, and the hooks keep failing.

In the third case, run the forced reload at the Claude Code prompt:

```text
/reload-plugins --force
```

Trust this output over the transcript, because the failure itself is shown only once per session for each hook event and command.